One run leaves exactly one row on the Quality Register, the command-center page listing open corrective actions, because both member skills write under the key `<site>_<ncr_ref>`: `ncr-writeup` creates the row at step 2, then `root-cause-capa` fills in the 8D fields at step 6. A single report on the register comes at the end, claiming an update only if a publish returned a URL during that run and never claiming the page was shared; the fallback line is "The Quality Register was not updated: [reason]." The chain that adds no row itself is Claude for Manufacturing's `inspection-to-capa`.